Transaction work is handled by two skills, merger-model and deal-tracker, filed under Transaction Support. Presentation work has another pair, strip-profile and pitch-deck, filed under Presentations. The largest category, Deal Materials, holds cim-builder, teaser, process-letter, buyer-list, and datapack-builder. Added up, these are the nine skills in three categories that Anthropic's Investment Banking Plugin provides in the anthropics/financial-services GitHub repository.